The MuleSoft MCP server has four key features according to its listing in the Claude marketplace: Scan, Discover, Govern and Monitor. Scan surfaces services automatically, without manual cataloging. Discover offers search and browsing of APIs, agents, MCP (Model Context Protocol) servers and large language models in one place. Govern applies and enforces policies across the landscape. Monitor tracks traffic, cost and performance in a consolidated view.